A scheduled deployment in Claude Managed Agents combines a cron expression, a timezone and initial events in one call. The design notes in cma-primitives.md for the launch-your-agent skill present it as the headline moment showing that the agent is a worker, not a chat, and say the roughly 60-minute flow can credibly end with the founder's agent live on a recurring schedule. They advise testing it instantly with a manual `run` before trusting the cron:

```
POST /v1/deployments/:id/run
```